`exclude_tools` is one of two safeguards for running context editing on Claude Opus 5.6 or Claude Sonnet 5.6. Context editing (Claude API beta `context-management-2025-06-27`) removes old tool results from the transcript, and these two models receive no warning beforehand. Either list the tool whose results matter in `exclude_tools`, or test that the model saves what it needs to memory in time.